**Taking the spending ceiling off a trusted run**

Priya, a research engineer, started an agent on a literature survey with a spending ceiling. She has checked its progress, trusts where it is heading, and is tired of bumping the limit. She wants it to run with no ceiling at all.

Her ceiling is a session budget in Claude Managed Agents, an enforced cap on what one session can spend at public list prices. With the Python SDK (`anthropic>=0.121.0`) and the `managed-agents-2026-04-01` beta, she clears it by passing `budget=None` to `sessions.update`:

```python
BETAS = ["managed-agents-2026-04-01"]

uncapped = client.beta.sessions.update(session.id, budget=None, betas=BETAS)
print("budget:", uncapped.budget)
# budget: None
```

From that call onward the session is uncapped, and its `budget` field reads `None`. The removal is permanent: this session can never be given a budget again, so Priya should be sure before she runs it.